A financial newsroom uses Opus 5.5 on the Claude API to write long summaries of earnings calls. The editors like the quality and refuse to switch models, but they watch the text arrive too slowly while the story loses value.

Fast mode addresses this. It runs Opus 5.5 with a faster inference configuration, so the model doing the work is the same one. It gives up to 2.5 times the output tokens per second (OTPS), the rate at which a response is generated between its first and last token. The price is two times the standard Opus 5.5 price.

Long summaries suit it, because its gain is mostly in OTPS rather than in time to first token, the wait before any response appears. The 2.5 figure is a maximum, so the newsroom should compare fast mode with standard Opus 5.5 on its own calls before paying double.